**Q: I've set up this kind of tool before and some settings always need revisiting. Which parts of the commercial-legal practice profile tend to get changed?**

The `cold-start-interview` skill of the commercial-legal plugin, in Anthropic's claude-for-legal repository, names three areas as the ones most often adjusted after first setup. The first is the escalation thresholds and approval matrix, which record who can approve what and when to escalate. The second is the playbook positions on limitation of liability (LoL), indemnity and DPA. The third is the "one thing" deal-breaker, the term your team named as its deal-breaker during the interview. All three sit in the practice profile, the plain text file that the interview writes and that you can read and edit directly.